# The `/one-pager` Command in the Investment Banking Plugin

A strip profile is a one-page summary of a company prepared for pitch books and deal materials. The Investment Banking plugin, kept in Anthropic's GitHub repository anthropics/financial-services, includes a command that builds one in PowerPoint using a branded template:

```
/one-pager [company]
```

The argument is a company name or a ticker. When the user supplies neither, the command has Claude ask, "What company would you like to profile?"

Work proceeds through five steps in a fixed order. Claude first gathers the company information, then checks which PPT (PowerPoint) template skills are available, then loads the `strip-profile` skill, then reviews the slide visually, and finally delivers the output.

The third step is where the profile is actually created. Claude invokes the skill with this instruction:

```
skill: "strip-profile"
```

Before researching or drawing anything, Claude confirms that the user wants the single-slide, one-pager format and asks whether the profile should emphasize any specific focus areas. The slide it then builds has a 4:3 aspect ratio, measuring 10" x 7.5". It carries the profiled company's brand colors, and its section headers include accent bars.

Three items come out of the final step. The first is the one-pager itself as a PowerPoint file in .pptx format. The second is an image preview of the slide, intended for quick review. The third is a summary of the key data points that the slide includes.